**Q: Zoom Contact Center iOS SDK: key interface methods?**

A: Six are listed under "Interface" in the iOS reference map of the Zoom plugin for Claude, the partner-built plugin in Anthropic's knowledge-work-plugins repository:

- `sharedInstance`
- `chatService`
- `zvaService`
- `videoService`
- `scheduledCallbackService`
- `getCampaigns`

Four of these names end in `Service`: `chatService`, `zvaService`, `videoService` and `scheduledCallbackService`. The remaining two are `sharedInstance` and `getCampaigns`. The map, which belongs to the plugin's contact-center skill, sorts the SDK's key methods into three groups, and this interface group sits beside a service lifecycle group and a video group.